**Q: How do I verify my gateway isn't altering what Claude Desktop on 3P sends?**

Take one request from a session in the Claude or Code tab and look at two versions of it: the request that your LLM gateway received and the request that it sent to the provider. Compare the `system`, `tools`, and `messages` fields in the two. Apart from `cache_control` markers, which are the prompt caching breakpoints, the content of those fields should be identical.

The check matters on models with preserved thinking. There, the provider ties each thinking block to the `system`, `tools`, and `messages` content before it, and it can reject a request when that content has changed.